`error.details.error_code` is the field in which the Claude API's beta Create Workspace endpoint, `POST /v1/organizations/workspaces`, names an endpoint-specific failure. When a request fails for one of the reasons listed for this endpoint, the response body carries a code such as `approval_required` or `storage_verification_failed` at that path. Those codes are not the whole set of possible failures: like every method, Create Workspace can also return the general HTTP errors.